Owen runs the network gateway at a manufacturing firm and keeps an allowlist of outbound URL patterns. He added the path for streaming a whole agent conversation, then guessed the path for a single strand by analogy, ending it in `/events/stream`. His gateway now blocks the developers' strand streams.

The two streaming endpoints of beta Managed Agents follow different patterns. A session's event stream includes `/events` in its path, but a thread's event stream leaves it out:

```
GET /v1/sessions/{session_id}/events/stream
GET /v1/sessions/{session_id}/threads/{thread_id}/stream
```

In the Anthropic TypeScript SDK, the first is called by `client.beta.sessions.events.stream(sessionID, { ...params })` and the second by `client.beta.sessions.threads.events.stream(threadID, { ...params })`. The SDK method for threads contains the word `events` even though its URL does not. Owen changes his thread rule so that `/stream` directly follows the thread ID.